Claude Opus 5.6 and Claude Sonnet 5.6 belong to Anthropic's current model lineup and share several specifications. Each has a 1M-token context window, 128K max output tokens on the synchronous Messages API, adaptive thinking that is always on, and a reliable knowledge cutoff of October 2026. On the Claude API, the effort parameter defaults to `medium` for both. Base prices differ: Claude Opus 5.6 costs $4 input and $20 output per million tokens, and Claude Sonnet 5.6 costs $2 and $10.